A firewall-rule reviewer keeps five separate environment variables, one model name per deployment target, and someone on the team mistypes one at nearly every release. The organization is verified through an Anthropic verification program, as Claude Mythos 5.2 requires.

Only two strings are actually needed. Amazon Bedrock (bedrock-runtime) identifies Claude Mythos 5.2 as `global.anthropic.claude-mythos-5-2`. Every other platform that offers it uses the short form `claude-mythos-5-2`: the Claude API, Microsoft Foundry, Claude Models on Google Cloud (Google managed) and Claude Models on Google Cloud (Anthropic managed). A small helper in the team's own Python code replaces the five variables:

```python
def mythos_model_id(platform: str) -> str:
    if platform == "bedrock-runtime":
        return "global.anthropic.claude-mythos-5-2"
    return "claude-mythos-5-2"
```